During a short database failover, Aisha's developers lost access to Claude entirely. She was surprised, because she had left the proxy configured to let requests through whenever its database was down. The postmortem showed that the replicas had stopped passing their readiness check and the load balancer had stopped sending them traffic.

The Claude apps gateway checks spend limits against Postgres and, by default, fails open: if the store is unreachable or exceeds the two-second timeout, the request proceeds. That behavior is useful only while the load balancer or orchestrator keeps routing traffic to the gateway, since a replica that receives no requests has nothing to let through. The setting Aisha needs is `store.readiness_grace_seconds`, which keeps gateway replicas passing their readiness check through a short Postgres outage. With replicas still in rotation, the fail-open spend check can do its job.